An Amazon Bedrock account that steers its own Opus model might not have Claude Code's built-in Sonnet model enabled. Claude Code allows for this when deciding which model runs background tasks, like generating session titles: pinning Opus alone is treated as a primary model selection, and the tasks follow it. The combination that triggers this is `ANTHROPIC_DEFAULT_OPUS_MODEL` set while `ANTHROPIC_DEFAULT_SONNET_MODEL` is left unset.